**The ongoing cost of a `tool_result` block**

A `tool_result` block is how the output of a tool call is appended to a conversation on the Claude API. It counts toward the input-token budget on every subsequent turn, even after the agent has processed the content and moved on. For re-callable tools such as file reads, API queries and search, carrying the verbatim output forward is often unnecessary, since the agent can call the tool again when needed. In Python, a block looks like this:

```python
{"type": "tool_result", "tool_use_id": "t0", "content": "...file text..."}
```